The team behind a mobile puzzle game has a script that asks the Claude API to draft release notes. It works on a developer's laptop, where he signed in to the `ant` command-line tool with `ant auth login`. To run the script on every merge, he considers copying his personal login token into the continuous integration (CI) pipeline.

For Claude API calls made in CI, the method to use is Workload Identity Federation. He should set up the pipeline to authenticate that way and leave his `ant auth login` credentials out of it.

His login still serves for the `curl` calls that he makes from his own shell. There, `ant auth print-credentials --access-token` prints the active profile's access token, and he sends it in the `Authorization` header as a bearer token.